The client ID (`clid_...`) links an app to its App Attest registration in Claude for Foundation Models, the beta Swift package for Claude on Apple platforms. To get and use one:

1. In Xcode, add the **App Attest** capability to the target under **Signing & Capabilities**.
2. At `platform.claude.com/keys/app-integrations`, click **Create app integration**. This needs the admin role.
3. Enter a name, select a workspace (it can't be changed later), and add the Team ID and bundle IDs.
4. Copy the ID from the **Overview** tab into your code.

```swift
ClaudeLanguageModel(name: .sonnet5, auth: .appAttest(clientID: "clid_..."))
```